**We pull Claude's Activity Feed to watch IP allowlist edits. Any blind spot I should know about?**

One: the system that reads the feed can itself be blocked. A write through the IP allowlist Admin API (beta) replaces the whole list, so it can drop the range that your feed reader uses. Set an alert for when that system receives a 403.

Otherwise you're watching the right place. The Activity Feed is part of the Compliance API, and once that API is set up, the feed records each range that a request adds or removes. A Claude Console organization without the Compliance API has no record of who changed the list.